Inspecting and modifying traffic, writing rules more complex than a domain allowlist, and logging every network request for audit all call for replacing the built-in proxies of Anthropic Sandbox Runtime (srt) with a custom one. One example is mitmproxy running a filtering script on port 8888:

```bash
mitmproxy -s custom_filter.py --listen-port 8888
```

A caveat applies: per the srt README, the new configuration format does not yet support custom proxy configuration, and the feature is to arrive in a future release. The README's name for this option is "Bring Your Own Proxy".